**EVENT_SUBSCRIPTION, EVENT_UPDATE and the state updates in Zoom RTMS**

`EVENT_SUBSCRIPTION` is `msg_type` 5 on the Zoom RTMS signaling WebSocket, and it goes from client to server to subscribe to events. Three related messages travel from server to client. `EVENT_UPDATE` (6) is an event notification, `STREAM_STATE_UPDATE` (8) reports that the stream state changed, and `SESSION_STATE_UPDATE` (9) reports that the session state changed. The manual WebSocket example in the partner-built Zoom plugin (anthropics/knowledge-work-plugins) lists all four and logs the two state messages:

```javascript
case 8:  // STREAM_STATE_UPDATE
  console.log('Stream state:', msg.state);
  break;
case 9:  // SESSION_STATE_UPDATE
  console.log('Session state:', msg.state);
  break;
```